**Separate analyses, input order, no synthesis step**

Customers first, then Employees, Investors and Suppliers: the four impact analyses in the Claude Cookbook's parallelization example appear in the same order as the input list, even though the LLM calls run concurrently. They stay separate documents, because nothing combines them after the calls finish and the example only prints them:

```python
for result in impact_results:
    print(result)
    print("+" * 80)
```

The ordered list `impact_results`, one entry per input, is the return value of `parallel()` in the "Basic workflows" notebook, published December 19, 2024 as sample Python rather than production code.